**Still on Claude Opus 5. A teammate says fast mode needs no beta flag these days and costs $8 / $40. True for us?**

Those details describe Claude Opus 5.5. On Claude Opus 5, fast mode is a research preview on the first-party Claude API, and it's priced at $10 / $50. Messages API requests have to include this beta:

```
fast-mode-2026-02-01
```

So keep the beta value in your Opus 5 Messages API requests, plan costs around $10 / $50, and send that traffic through the first-party Claude API. The $8 / $40 price with no beta flag applies only if you move to Opus 5.5.